**What to keep in case a fallback credit retry needs escalating**

A fallback handler that may someday need outside help should preserve an identifier from each half of the exchange. In Claude Platform's fallback credit beta (`fallback-credit-2026-07-01`), the halves are a refusal, which can carry a credit token, and a retry that tries to redeem that token on another model. Should the token be rejected or the credit not apply for reasons the developer can't work out, support is sent the pair together: the request ID of the refusal and the request ID of the retry.